**The server's role in MCP sampling with tools**

The MCP server is the party that executes tools in Model Context Protocol sampling with tools. Sampling lets a server request LLM generations through the client. When the LLM answers with `tool_use` blocks (its requests for tool calls), the client returns that response to the server, which then runs the tools, for instance `get_weather("Paris")` and `get_weather("London")`. Neither the client nor the LLM runs them. The flow applies to clients that declared `sampling.tools`. Sampling is deprecated as of protocol version `2026-07-28`, and new implementations SHOULD NOT adopt it.